**Q: First time trying this: I have a Zod schema and want Claude's answer back as an object matching it, instead of calling `JSON.parse` on text. How does that look in the Anthropic TypeScript SDK?**

Wrap the schema in `zodOutputFormat`, pass it as `output_config.format` to `client.messages.parse()`, and read the result from `message.parsed_output`. The helper is imported from `@anthropic-ai/sdk/helpers/zod`, and in this example `z` comes from `zod/v4`. `zodOutputFormat` creates a JSON schema output format from your Zod schema, and the response is validated and parsed using Zod.

```ts
import { zodOutputFormat } from '@anthropic-ai/sdk/helpers/zod';
import Anthropic from '@anthropic-ai/sdk';
import { z } from 'zod/v4';

const client = new Anthropic();

const NumbersResponse = z.object({
  primes: z.array(z.number()),
});

const message = await client.messages.parse({
  model: 'claude-sonnet-5-6',
  max_tokens: 1024,
  messages: [{ role: 'user', content: 'What are the first 3 prime numbers?' }],
  output_config: {
    format: zodOutputFormat(NumbersResponse),
  },
});

console.log(message.parsed_output?.primes); // [2, 3, 5]
```